A trivia bot for a gaming community posts `content[0].text` to the channel and calls a score lookup tool between rounds. Since its upgrade to Claude Sonnet 5.6, it crashes on some questions and works on others.

Any Claude Sonnet 5.6 response can begin with `thinking` blocks, so the first element isn't always text. Choosing blocks by `type` handles both cases. In the Python SDK:

```python
for block in response.content:
    if block.type == "text":
        print(block.text)
```

Skipping thinking blocks for display is different from discarding them. In the bot's tool-use loop, each `thinking` block has to be passed back to the Messages API exactly as received. That includes the empty ones, which by default hold a signature and no text on Claude Sonnet 5.6.